A protocol writer looking for where a topic belongs can go by number. Statistical Considerations is 9, Study Assessments and Procedures is 8, and Study Intervention Discontinuation and Participant Discontinuation/Withdrawal is 7. Study Design, Study Population and Study Intervention are 4, 5 and 6. Protocol Summary, Introduction, and Objectives and Endpoints are 1, 2 and 3, and a Statement of Compliance comes before all of them. This numbering is from the table of contents of `FDA-Clinical-Protocol-Template.md` in the clinical-trial-protocol skill of Anthropic's anthropics/healthcare repository.